Two things are needed before the Claude API's tool runner (beta) can execute a PHP tool: a description of the tool for Claude and code to call. The description is an array holding `name`, `description` and an `input_schema` made of `type`, `properties` and `required`, passed as `definition`. The code is a closure passed as `run`. One object carries both, an `Anthropic\Lib\Tools\BetaRunnableTool`.

```php
$shout = new BetaRunnableTool(
    definition: [
        'name' => 'shout',
        'description' => 'Convert text to upper case.',
        'input_schema' => [
            'type' => 'object',
            'properties' => ['text' => ['type' => 'string']],
            'required' => ['text'],
        ],
    ],
    run: fn (array $input): string => strtoupper($input['text']),
);
```